At a growing design studio, Tomás is the entire HR department. In one week he screens candidates, welcomes two new hires, chases managers for their annual appraisals, compares salaries and answers a question about the leave rules. He wants one starting kit for Claude rather than explaining each kind of task from scratch.

The Human Resources plugin for Claude Cowork covers that range. It streamlines people operations across recruiting, onboarding, performance reviews, compensation analysis and policy guidance. The plugin ships with ready-made skills, including `/org-planning` for headcount planning, org design and team structure optimization, and `/people-report` for headcount, attrition, diversity or org health reports.

Tomás adds the plugin in Claude Cowork and treats its skills as a starting point that he can customize with his own practices. In an organization where an admin manages plugins, the Human Resources plugin may not be available yet.